**Need the `source` block for the Claude Enterprise MCP tunnel chart in Argo CD. We're on 3.1+ and want exactly the chart we verified.**

Argo CD 3.1 or later takes an `oci://` source that points at Anthropic's public registry:

```yaml
source:
  repoURL: oci://us-docker.pkg.dev/anthropic-public-registry/charts/tunnel
  path: .
  targetRevision: <chart-digest>
```

Fill `targetRevision` with the digest of the chart that you verified, and keep a digest there. A chart version in that field doesn't pin anything to your verified copy, because Argo CD then deploys whichever chart the registry serves. This form applies from 3.1 onward. Earlier Argo CD releases use a source with a `chart` field, which accepts only a version.